An operations analyst is about to launch a job that condenses an agent's old conversations into notes. He has three questions: what to feed it, whether he can influence how the notes are arranged, and whether the results arrive immediately.

The job is a dream, the Dreaming batch job for Claude Managed Agents shown in Anthropic's "Agents that remember" workshop. A dream's `inputs` are what it reads from; in the workshop, these are an existing memory store plus historical and recent sessions. The `instructions` value is an optional steering prompt that shapes how the dream organizes what it extracts. The workshop's example is:

```bash
--instructions "I am attending CwC, and I want to remember what I've learned."
```

A dream runs asynchronously, and its progress can be watched on the Console's dreams page. Its output is a new memory store, whose ID appears in the dream's `outputs` array.